`permissionMode`, `hooks`, `mcpServers`, and `initialPrompt` are frontmatter fields that Claude Code ignores in a plugin agent file, the Markdown file that defines a subagent inside a plugin. Writing them there has no effect. An agent file can't add hooks or MCP servers by itself, so a plugin author declares those as components of the plugin: hooks in `hooks/hooks.json` and MCP servers in `.mcp.json`, both at the plugin root.